Workspace geo is the Claude Platform data residency setting for where data is stored at rest and where endpoint processing, such as code execution, takes place. On Claude Platform on AWS it is not configurable. Claude Managed Agents sessions on that platform run with a workspace geo of `"us"`. The separate `inference_geo` parameter, which controls where model inference runs, is available on Claude Platform on AWS.